Hamid freelances on a bakery chain's ordering site. After an automated review he wants to know who flagged each problem, where it sits in the code, and what to fix first.

The `/pr-review-toolkit:review-pr` command in the PR Review Toolkit plugin gives Claude a template for organizing findings. Each finding names the review agent that raised it and gives a file and line:

```markdown
# PR Review Summary

## Critical Issues (X found)
- [agent-name]: Issue description [file:line]

## Important Issues (X found)
- [agent-name]: Issue description [file:line]

## Suggestions (X found)
- [agent-name]: Suggestion [file:line]

## Strengths
- What's well-done in this PR

## Recommended Action
1. Fix critical issues first
2. Address important issues
3. Consider suggestions
4. Re-run review after fixes
```

The Recommended Action list sets Hamid's order of work: critical issues, important issues, suggestions, then another review once the fixes are in.